Players of a text adventure game have started posting screenshots in which the narrator's prose contains `<thinking>` tags and what looks like a raw function call. The game runs on Claude Opus 5 with `thinking: {"type": "disabled"}`, and the developer has begun stripping the tags with a regular expression.

With thinking off, Claude Opus 5 can put `<thinking>` and other internal XML tags in its output, or write a tool call into its text. The recommended remedy on the Claude API is adaptive thinking at a lower effort level. Adaptive thinking is selected by omitting `thinking` or sending `{"type": "adaptive"}`, and effort is set in `output_config.effort`:

```json
{
  "thinking": {"type": "adaptive"},
  "output_config": {"effort": "low"}
}
```

His regular expression only hides the symptom, since a tool call written as text never runs.